**Referring to a specific teammate in later prompts**

If you plan to mention a particular member of a Claude Code agent team again, decide what it is called when you ask for it, for example:

```text
Spawn two teammates to review this PR. Call them security and performance.
```

The lead session labels each teammate at spawn, and stating your choice up front makes those labels predictable. Teammates use the same labels to message one another. In Claude Code's experimental agent teams feature, this label is the teammate's name.